**Timeline: Elation Health moves Clinical Insights to Claude**

Elation Health runs an electronic health record (EHR) platform for primary care. Clinical Insights is its feature for searching and summarizing patient chart data. The sequence below follows Anthropic's customer story.

**August 2025.** Elation launched its clinical AI platform.

**September 2025.** Clinical Insights first launched, using another model provider. Three challenges limited it. Results took a median of 26 seconds to first appear, too slow for tightly scheduled visits. Clinicians needed clear citations to the underlying chart data before they could trust a summary. The model also had to fit regulated healthcare workflows, with HIPAA-compliant environments and strict governance frameworks.

**Three days of integration.** A small engineering group wired Claude into internal builds, reusing the existing chart-search and Clinical Insights infrastructure. In several places the team simplified prompts and took out workaround logic written for other providers.

**Roughly two weeks of rollout.** The Claude-backed version reached 100% of users without disrupting clinician workflows.

**After the migration.** With the feature running on Claude Haiku 4.5, the median time to start seeing insights fell by 61%. Streaming responses in the UI let clinicians begin reading while an answer is still being generated. Usage of Clinical Insights doubled, it became Elation's fastest-adopted AI feature, and weekly prescriber usage trended steadily upwards. Counting from the August 2025 launch, overall adoption of AI tools across the platform more than tripled among active clinicians.

**Work under way at the time of the story.** Elation was exploring whether Claude could help reconcile external documents and historical data so charts stay complete with less manual effort. It was investigating more efficient triage and routing of inbox messages, and working to surface insights proactively in more parts of the EHR, without a search each time.